Instruction-by-instruction judgment is how an engagement census should be read. The census counts the artifacts that each scaffold instruction leaves in a Claude app's transcripts, and a single prompt can contain both live text and ignored text. One measured case showed exactly this split: a forced-reasoning ritual counted zero everywhere, while a plan-file instruction was engaged in 17 of 20 runs. A verdict on the prompt as a whole would have misdescribed one of the two.